The two-request split sends Claude Sonnet 5.5 one Claude API request to work out the answer and a second to produce the JSON. Tested on reasoning tasks with JSON output, such as those needing a few steps of working out, it scored high on both answer accuracy and JSON compliance. Its drawback was size of expense: cost and latency were both very high. A single request with adaptive thinking is the approach recommended for these tasks when no tools are involved.